A bookkeeping client sends an accountant a contractor payment report in early January, and he wants a plain list of what is left for him to do. The 1099 prep package produced with the tax-season-organizer skill, part of Anthropic's Small Business plugin, closes with a next steps checklist for the accountant:

- collect missing W-9s
- confirm unknowns
- review near-threshold payees
- verify corporation exemptions
- confirm 1099-K overlap handling
- file by January 31

Most items point back to earlier sections of the package. W-9 status is recorded as on file, missing, or unknown for each payee. Near-threshold payees are those paid USD 400 to USD 599, just under the USD 600 at which the skill counts a 1099-NEC as required for services. The 1099-K item concerns PayPal and Stripe, which the skill says issue their own forms.